**The newest version isn't the right target after Mythos Preview**

It is tempting to assume that the latest model reads everything before it, but a conversation leaving Claude Mythos Preview loses its reasoning on Claude Fable 5.2, on Claude Fable 5.1, and on every other destination except two. Those two also accept thinking blocks from Claude Opus 5, a one-way arrangement because Opus 5 ignores the blocks they write. The models in question are Claude Fable 5 and Claude Mythos 5.